**Telling releases and environments apart on a dashboard**

Jun ships a new release of a support triage agent and wants to compare it with the previous one, without staging traffic mixed in. He has been noting deployment times in a spreadsheet to split the charts.

The Claude Agent SDK can label the data itself. Values in `OTEL_SERVICE_NAME` and `OTEL_RESOURCE_ATTRIBUTES` are applied as OpenTelemetry resource attributes on every span, metric and event the agent emits. In Python, alongside the exporter variables:

```python
options = ClaudeAgentOptions(
    env={
        # ... exporter configuration ...
        "OTEL_SERVICE_NAME": "support-triage-agent",
        "OTEL_RESOURCE_ATTRIBUTES": "service.version=1.4.0,deployment.environment=production",
    },
)
```

In TypeScript, `env` replaces the inherited environment, so `process.env` is spread first:

```typescript
const options = {
  env: {
    ...process.env,
    // ... exporter configuration ...
    OTEL_SERVICE_NAME: "support-triage-agent",
    OTEL_RESOURCE_ATTRIBUTES:
      "service.version=1.4.0,deployment.environment=production",
  },
};
```

Without the override, `service.name` is `claude-code`.